**The last-block TTL conflict**

The last-block TTL conflict is one of the documented 400 errors in Claude API prompt caching. It arises when the final block has an explicit `cache_control` marker, the request also sets the top-level `cache_control` field, and their TTLs disagree. The fragment shows it: 1 hour on the block against the 5-minute default above it. With equal TTLs there is no error, and automatic caching simply does nothing.

```json
{
  "cache_control": {"type": "ephemeral"},
  "messages": [
    {"role": "user", "content": [
      {"type": "text", "text": "<latest turn>", "cache_control": {"type": "ephemeral", "ttl": "1h"}}
    ]}
  ]
}
```